# Design note: choosing the key scope for a Compliance API collector

**Context.** A Claude Enterprise customer plans a collector, meaning a program that calls the Compliance API on the organization's behalf. The API can return activity feed events, chat data, and file content across the organization's Claude deployments. It also includes audit log events, which gives the organization a full view across those deployments. The open design question is which access key the collector should hold.

**Option A: a key limited to one organization.** An Owner opens Organization settings > API and clicks "+Create key" under Keys. The resulting key is limited to that Owner's own organization. This fits a collector that serves a single organization.

**Option B: a key that covers all linked organizations.** This option exists when the parent organization is enrolled in Centralized Management. A parent Owner goes to admin.claude.com > API keys and creates a key that covers every organization linked to the parent. It fits a collector that gathers data for the whole group.

**Prerequisite for either option.** The Compliance API has to be enabled. The Primary Owner does that in a standalone organization, the parent's Primary Owner does it for linked organizations, and a parent Owner does it under Centralized Management.

**Alternative to building.** A custom collector may be unnecessary. Security and compliance platforms offer integrations built on the Claude Compliance API, and a team that already uses one of those platforms can monitor Claude activity from within it.